**Q: What does `server` mean in a managed MCP entry, and does every built-in connector need an OAuth client ID?**

In Claude Desktop on 3P (third-party), the `server` attribute of a `managedMcpServers` entry names the bundled connector that the entry turns on, and you set it instead of a transport. Examples are `microsoft365`, shown in the in-app configuration window as Microsoft 365, and `websearch`, shown as Web search. Each built-in server has its own fields, so don't assume that one connector's settings fit another. As for `clientId`, the OAuth app client ID, it is required for `microsoft365` but optional for GitHub, where people can connect with their GitHub CLI sign-in instead.